Tax on an invoice for a Claude Pro, Max, or Ultra plan purchased on the web is calculated from the subscriber's billing address. That billing address is taken from the address on the payment method. In practice, the address attached to the payment method that pays for the Claude plan is the input Anthropic uses when working out the tax shown on the invoice.